**Q: Our scores are all saved, but the separate session that reads failures and suggests changes for our Claude app crashed and took its reasoning with it. How should we have set this up?**

A: That session is the proposer/analyzer of your eval hill-climbing loop, the cycle of changing the app and re-running a fixed eval. When it runs as its own long-lived session, its working artifacts belong under the flow directory, where the loop keeps its state and round files. Store the traces and scores it was handed, plus its rationale for each change. With those saved, an interrupted loop can reconstruct the proposer itself and not only the score history.